**Q: I thought Claude was stuck with whatever tools my SDK MCP server had when the session began. Is adding a tool halfway through really impossible in the TypeScript Agent SDK?**

It's possible when Claude Code advertises the `sdk_mcp_tools_list_changed` capability, which it does in v2.1.286 or later. With that capability, a `tools/list_changed` notification from an SDK MCP server (an in-process MCP server in your application) makes Claude Code list that server's tools again. A tool the server adds mid-session then reaches Claude.

To confirm support, check the `capabilities` array on the init message, `SDKSystemMessage`:

```typescript
if (message.type === "system" && message.subtype === "init") {
  const relistsTools =
    message.capabilities?.includes("sdk_mcp_tools_list_changed") ?? false;
}
```